**Three ways file contents can get out**

The contents of a file in an agent's sandbox could leave in a post to an outside host, in the agent's reply, or in tool output. The last two routes stay available for anything the agent may read, so a file that must never leave should not be placed in the sandbox at all. The first route, for instance an upload issued from `bash` over an open network, has controls in Claude Managed Agents (beta): limited networking and the domain list for `web_fetch`.